Tool calls and tool results larger than 10,000 bytes come back shortened from a default request for a cloud session transcript in the Claude Enterprise Compliance API. That matters most for tool call inputs, since a cut-off `tool_use` input stops being valid JSON and should not be parsed. The fix is to fetch the transcript again with a bigger cap, or with `-1` for the server's maximum of roughly 1 MiB per string. A cap of `0` is rejected with 400 Bad Request. Inputs are governed by `tool_use_input_max_bytes` and results by `tool_result_max_bytes`.